An hour or two was all it took to get a working prototype ready to share, one that showed an idea in real life with real users and real data. The old route was persuading a group of engineers to build it. Engineers who did not know how to build in the mobile apps benefited too. These claims about Spotify come from Niklas Gustavsson, its Chief Architect and VP of Engineering, who told Claude Code creator Boris Cherny in Office Hours that such things "were unimaginable a year ago, and now we're doing them every day."